Pasting a secret into a terminal is a step that a solo developer of a bedtime-story app would prefer to skip. He has a Claude Console account and a laptop with a browser, and he has just installed `ant`, Anthropic's command-line tool for the Claude API. Now the tool needs to know who he is.

A single command handles the sign-in:

```bash
ant auth login
```

It opens an OAuth flow, a browser-based authorization, against the Claude Console. When he finishes in the browser, the resulting credentials are stored locally on his machine. From that point the CLI uses the stored credentials to call the API, so a command such as `ant messages create` is ready to run.

This flow relies on a browser. If he later moves story generation to a host that has none, the CLI has separate authentication options for that case.